**I can't find refusal fallback middleware in the `anthropic` Rust crate. Do I have to write my own retry?**

The Claude API Rust SDK has no refusal fallback middleware, and the replacement is server-side fallbacks, a beta feature named `server-side-fallback-2026-07-01`. Build the request with the beta `MessageCreateParams`, add the beta, set `fallbacks`, and send it through `client.beta().messages()`:

```rust
use anthropic::types::beta::messages::{BetaFallbacksParam, BetaMessageParam, MessageCreateParams};

let params = MessageCreateParams::new("claude-opus-5-6", [BetaMessageParam::user("Hello")], 16000)
    .add_beta("server-side-fallback-2026-07-01")
    .fallbacks(BetaFallbacksParam::Default);
let message = client.beta().messages().create(params).await?;
```

The `add_beta()` call is required, since `fallbacks` doesn't add the header. Import `MessageCreateParams` from `types::beta::messages`, not `types::messages`. On a platform without server-side fallbacks, you do have to retry on the fallback model yourself.